A developer building a new internal spending report for a Claude Platform organization should pass over the Usage and Cost API, since it is the legacy source of usage and cost data. If the organization is a Claude Enterprise (claude.ai) one, the report's key must carry the `read:analytics` scope. The interface to build on, still in beta, is the Usage and Cost Analytics API.